`short_dim` sets the target length in this Python pattern, which uses the `voyageai` package and NumPy to truncate Matryoshka embeddings (coarse-to-fine vectors) from Voyage AI's `voyage-code-4`. The slice keeps the leading 256 of the default 1024 dimensions. `embd_normalize` then divides each row by its Euclidean norm, raising a `ValueError` on a zero norm.

```python
import voyageai
import numpy as np


def embd_normalize(v: np.ndarray) -> np.ndarray:
    row_norms = np.linalg.norm(v, axis=1, keepdims=True)
    if np.any(row_norms == 0):
        raise ValueError("Cannot normalize rows with a norm of zero.")
    return v / row_norms


texts = ["Sample text 1", "Sample text 2"]
embd = voyageai.Client().embed(texts, model="voyage-code-4").embeddings
short_dim = 256
resized_embd = embd_normalize(np.array(embd)[:, :short_dim]).tolist()
```